A stock controller at a nut orchard finds that a delivery was logged against the wrong day and a withdrawal from the store was recorded twice. She asks which kinds of record Claude is able to remove from the farm system.

The tool list for agri-mcp.tcit.cl, the connector that lets Claude work inside the cloud farm-management platform AGRI, includes these delete tools:

```
agri_delete_application_orders
agri_delete_goods_issues
agri_delete_goods_receipts
agri_delete_harvest_tags
```

They remove application orders, goods issues, goods receipts and harvest tags. Her wrong delivery entry falls under `agri_delete_goods_receipts`, and the doubled withdrawal under `agri_delete_goods_issues`. Delete tools in agri-mcp.tcit.cl are marked destructive so that Claude asks before making irreversible changes. They also require an AGRI account and run with the permissions of the connected user.